**We have an older Linux box, and Claude Desktop says "Claude Code didn't run" on it over SSH. Is the machine too old?**

Possibly. The message `Claude Code didn't run on <host>` goes with the install error `[CLI_NOT_RUNNABLE]`, and one cause is a glibc older than 2.17. Check the version on the host:

```bash
ldd --version
```

An old glibc is one cause of this code, so a version of 2.17 or newer rules out only that cause.

A different install error in Claude Desktop SSH remote sessions starts with `Unsupported remote platform`. If **View details** shows that message, use a host with a supported operating system and processor.